# Clearing stored data sooner while winding down Claude Enterprise

Complete every export before trying to purge Claude Enterprise data early, because saving the change immediately schedules older data for permanent deletion. The shortest value allowed is 30 days. Publicly linked artifacts remain, project chats are governed by the project retention period, and the memory of previously removed users is outside its reach. The setting that admins shorten to do this is the custom data retention period.